Server-side fallback pricing works per attempt. The feature, in beta on the Claude Messages API, retries a refused request on another model, so one API call can contain several attempts. Each of them is billed at the prices of the model that ran it. If a request to `claude-opus-5-5` is declined and `claude-opus-5` takes over, the second attempt is charged at Claude Opus 5 prices. The response's `usage.iterations` array has entries that name each model and its token counts.